**Q: We have services in a few languages using the Anthropic SDK. What's the option called for capping content size on OpenTelemetry spans?**

The setting is `traces.max_content_bytes`, and several languages spell it differently:

| SDK language | Name |
|---|---|
| TypeScript, Java, PHP | `traces.maxContentBytes` |
| C# | `Traces.MaxContentBytes` |
| Go | `option.WithOpenTelemetryTracesMaxContentBytes()` |

It controls how much content a span holds in Full content mode (`content` in the SDK), the mode that includes model prompts and responses. The default is 0.75 MB per span. When content exceeds the limit, the SDK shortens it and marks the span by setting `anthropic.content.truncated` to `true`. For a Claude API trace destination, the limit is set in the Console.